An insurance claims team handles customers through Zoom Contact Center, and their developer is extending an app that already reads customer interactions. The adjusters now want to see attached files and to check the state of a call recording. She wonders if the existing permission is enough.

Her app holds `contact_center:read:engagement:admin`, the OAuth scope (permission string) for getting an engagement, its events and its survey. The granular scopes reference in the Zoom plugin, a partner-built plugin in Anthropic's knowledge-work-plugins repository, gives the two new features their own scopes, each distinct from that general read scope:

```
Get an engagement's attachments:        contact_center:read:attachment:admin
Poll an engagement recording's status:  contact_center:read:engagement_recording_status:admin
```

She adds both strings to the scopes the app requests.